**A quote-first prompt gives your parser a new job**

Asking a model to quote its evidence ahead of a JSON answer changes the shape of the response. It now opens with a quote wrapped in `<source>` tags, or with `<source>none</source>` followed by null if nothing in the document supports an answer. Code that treats the full response as JSON breaks. The fix in Claude Academy's Introduction to Evals course splits the response string `text` at `</source>` and hands the last piece to Python's `json.loads`:

```python
answer = json.loads(text.split("</source>")[-1])
```